Two conditions end a running loop in Claude Code's Ralph Loop plugin: detection of the completion promise (the phrase signalling that the task is finished) or arrival at the maximum number of iterations. Until one of them occurs, every attempt by Claude to exit is intercepted by the stop hook, which returns the same prompt. The plugin's help command says the process begins when `/ralph-loop` creates a state file, and it gives that file's path as `.claude/.ralph-loop.local.md`.